**Three gates between a streamed `tool_use` block and running the tool**

A user-defined tool on the Claude API can set `eager_input_streaming: true` so that its input reaches a streaming client as it is generated. In exchange, the API stops validating and coercing that input, so the checking falls to the client. On Claude Opus 5.6 and Claude Sonnet 5.6, a tool that also sets `strict: true` is still checked, and its input can arrive all at once at the end. The client's work can be pictured as three gates.

*Gate one: why did the response end?* Tools run only when `stop_reason == "tool_use"`. Any other stop can interrupt the input partway, and the fragment usually parses as a valid partial object. A clean parse is therefore no evidence that the input is complete.

*Gate two: does the input match the schema?* The tool must not execute until the parsed input has passed the tool's schema. In a loop written by hand, TypeScript code calls `schema.safeParse(block.input)`, and Python code uses a pydantic model or explicit type checks. An object that parses but fails this check gets the same treatment as invalid JSON.

*Gate three: who performs that check?* With the Tool Runner (beta), the answer varies by helper. TypeScript's `betaZodTool` and Python's `@beta_tool` on a function with typed parameters validate first and never call `run` on failing input. The other helpers leave gaps. Java's annotated classes, Go's struct tags and Ruby's `BaseTool` let a missing required field through, while TypeScript's `betaTool()` and PHP's `BetaRunnableTool` pass along whatever was parsed.